A biology teacher maintains his school club's website on Hostinger in his spare time. He uses Claude Code but has never set up a JavaScript toolchain, and he wonders whether connecting Claude to his hosting account means installing runtimes and keeping a background process running on his laptop.

With the Hostinger Connector plugin, it does not. The plugin connects Claude to Hostinger's remote MCP server, where MCP (Model Context Protocol) is the way Claude reaches outside tools. Because that server runs remotely, there is nothing to install on his machine: no Node.js, no npm and no local server. He can sign in through his browser on first use and then work with his Hostinger services from Claude Code.